During code review of a PHP fleet maintenance tool, a teammate notices that some rules declared on the vehicle record reach Claude as schema keywords while others turn up only in description text. She suspects a bug.

This is how the Claude PHP SDK handles structured outputs, the feature that makes responses follow a JSON schema. Arguments to the `#[Constrained]` attribute on a model property fall into two groups.

**Sent in the schema and enforced by the API:** `description`, `format`, `const`, `itemClass`, and `minItems`, which is limited to 0 or 1.

**Removed from the sent schema:** `minimum`, `maximum`, `multipleOf`, `minLength` and `maxLength`. The SDK appends these to the field's description and validates the response against them.

```php
#[Constrained(format: 'email')]
public string $driverEmail;

#[Constrained(minimum: 0)]
public int $odometer;
```

In this pair, the email format travels as a real schema keyword. The odometer's lower bound is checked by the SDK in the PHP application.